Before approving engineering time, a finance lead asks what trimming an agent's bloated history might save. Her team's agent fetches one enormous file early and carries it through every later turn.

The Claude Cookbook's cost optimization guide, published August 9, 2026, measured a similar case on the Claude API in a notebook with Opus as its default model. A three-claim agent loop carried a ledger tool result of roughly 135K tokens, with prompt caching on. Unmanaged, the run cost $1.7945.

Tool use clearing (`clear_tool_uses_20250919`), which removes older tool results, cost $1.5722 at a 150K trigger, 12% cheaper. Server-side compaction (`compact_20260112`), which summarizes older turns, cost $1.5114 at the default 150K trigger, 16% cheaper. Both cut the context from about 150K tokens to about 15K. Both are set in `context_management.edits` through `client.beta.messages.create`. The figures describe those runs of that one workload.